**`Fast mode needs Vertex region`**

`Fast mode needs Vertex region` is part of a message that the Claude Code `/fast` command shows on Google Cloud's Agent Platform when the model runs in a region that doesn't support fast mode, the faster and higher-priced configuration. The supported locations for Opus 5.6 and Fable 5.2 are the global region, the US multi-region and the EU multi-region. In any other region, non-interactive sessions run at standard speed.